**Why an agent pauses after starting scripts, and what resumes it**

An agent that has just launched scripts and done nothing else stays quiet, as does one whose last response used no tool. It resumes on script output, on the end of a script or on an incoming message, and it can also resume when one of the calls turns into an MCP Task. If a script never managed to start, or the response launching scripts was cut off, the agent carries on at once. This is the waiting rule for sessions with async tools, a beta feature of Claude Managed Agents.